In a solar-installation quoting product, each installer's database row holds a connection ID that is written once at signup and treated as permanent. The team now plans to ask existing installers to approve an added permission.

The permanent ID will not survive that change. The product uses Linked billing (beta) on Claude Platform, where a connection ties a customer's Claude organization to a user profile so that Claude API requests can be billed to the customer. Approving different scopes, such as `offline_access` added to `billing:attribution`, replaces the connection. The code exchange after the approval ends the earlier connection and its OAuth tokens, then makes a new connection with a new ID.

The handler must store both the new connection ID and the new OAuth tokens. It also needs a failure path: after a 5xx response to that exchange, the earlier connection might have ended already.